**Setting up a security audit of Claude Enterprise. What permission do I request, and what should I know first?**

Request an Enterprise Admin API key with the `read:org_audit` scope. It is meant for security audits and is read-only, so it grants no ability to change anything.

Two points affect your planning. Only the primary owner can create a key that holds this scope; an organization owner can't select it and needs to ask the primary owner. The scope also reaches members' content: where the Compliance API is enabled, `read:org_audit` reads members' chats, files, projects, artifacts, and session transcripts. Whoever holds the key can read that material. It doesn't cover every API, though. The Spend Limits API and the analytics APIs fall outside it.